Raw `POST /v1/deployments`, sent with the `managed-agents-2026-04-01` beta header, creates a scheduled Claude Managed Agents deployment when the installed CLI or SDK lacks deployments, which are newer than the rest of the product. `ant beta:deployments --help` or Python's `hasattr(client.beta, "deployments")` reveals support. Two other routes perform the same setup step. `ant apply` takes a `deployments/<name>.md` file naming the agent and environment by path, or a reused environment by its `env_...` ID. The SDK's `deployments.create()` takes `schedule`, `initial_events` and `async_tools` once the agent and environment IDs exist.